# Glossary: tool and sandbox terms in Claude Managed Agents

These entries cover the beta of Claude Managed Agents. Code is for the Anthropic Python SDK, where `client = Anthropic()`.

**`agent_toolset_20260401`.** A tool type placed in an agent's `tools` list. One entry of this type turns on the prebuilt agent tools: bash, file operations, web search, and more.

**`configs`.** A list inside the toolset entry that holds per-tool options. An item identifies a tool with `name` and switches it with `enabled`, for example `{"name": "web_fetch", "enabled": False}`.

**Environment.** The definition of the sandbox in which an agent runs. It is created from a `name` and a `config`, and its ID comes back as `environment.id`:

```python
environment = client.beta.environments.create(
    name="quickstart-env",
    config={
        "type": "cloud",
        "networking": {"type": "limited", "allow_package_managers": True},
    },
)
```

**Cloud environment.** An Anthropic-managed sandbox, selected with `"type": "cloud"`. The quickstart uses this kind.

**Self-hosted sandbox.** The alternative to a cloud environment, meant for developers who want the agent's tools to run on infrastructure of their own.

**`allow_package_managers`.** A networking flag. Set to `True` under `limited` networking, it lets code in the sandbox reach public package registries and code hosts.

**Host list.** The hosts allowed under `limited` networking. The list also applies to web search and web fetch, although those two tools run outside the sandbox. The environment above names no hosts, so both tools would come back without search results or pages. The field's spelling depends on the SDK: `allowed_hosts` in general, `allowedHosts` for Java and PHP, and `AllowedHosts` for C# and Go.